**Q: Where are the Custom UI event interfaces declared in the Zoom Windows Meeting SDK?**

They are in the SDK's `customized_ui/` header folder, `SDK/x64/h/customized_ui/`. The Windows Meeting SDK guide in the partner-built Zoom plugin for Claude (anthropics/knowledge-work-plugins), written for SDK v6.7.2.26830, places each of the four interfaces in its own header:

- `ICustomizedUIMgrEvent` is declared in `customized_ui_mgr.h`.
- `ICustomizedVideoContainerEvent` is declared in `customized_video_container.h`.
- `ICustomizedShareRenderEvent` is declared in `customized_share_render.h`.
- `ICustomizedImmersiveContainerEvent` is declared in `customized_immersive_container.h`.

These are the interfaces an app implements when it uses Custom UI mode (`ENABLE_CUSTOMIZED_UI_FLAG`). For example, the full path to the video container interface is `SDK/x64/h/customized_ui/customized_video_container.h`. Open the matching header when you need to copy a method's exact signature.